At an accounting firm, a developer wrote a Model Context Protocol (MCP) tool that processes invoices. His workaround is clumsy: colleagues type the location of each document by hand into a text field. He would prefer that the host application show an ordinary dialog for choosing the document, and he wants to know who is working on that.

The MCP File Uploads working group covers this need. It focuses on declaring file inputs for tools and for elicitation so that hosts can offer native file pickers. Den Delimarsky leads the group, and its Discord channel is `#file-uploads-wg`. As a working group, File Uploads operates under a charter and aims at concrete outcomes such as SEPs, extensions, and code, which makes it the place to follow this topic.